A federation rule carrying the `workspace:manage_tunnels` scope is the prerequisite for letting an MCP tunnel deployment on Claude Platform (research preview) obtain its own credentials. With that rule, the setup component signs in to the Tunnels API using Workload Identity Federation, retrieves the tunnel token, creates the CA and server certificate locally and registers the CA, which spares anyone from copying a long-lived secret. Helm does this by default through `setup.enabled: true` (Managed mode). The approach is called programmatic access.